To reproduce a complaint, a developer of a photo-critique app copies a stored Claude Fable 5.2 conversation from production and replays it with a key from a personal, unrelated account. The saved history still contains every `thinking` block, but the replay behaves as if the earlier reasoning never happened.

The account is the reason. The Claude API drops Claude Fable 5.2 thinking blocks that another account produced, so the replayed conversation reaches the model without them.

For the reasoning to carry over, each stored conversation has to be replayed through the account that produced it, or through an account linked to that one. Here the developer reruns the test with the production account or a linked account. Recording the producing account beside each saved conversation makes the right choice easy later.